**Does everything under `client.beta` send the Managed Agents header?**

*That's how I assumed the Anthropic SDK works, and I'd like to confirm before I rely on it.*

Not everything does. Claude Managed Agents is still in beta, and the SDK adds `managed-agents-2026-04-01` with no action from you on six namespaces under `client.beta`: `agents`, `environments`, `sessions`, `vaults`, `deployments` and `deployment_runs`.

Two neighbours behave differently. Calls on `client.beta.memory_stores` get `agent-memory-2026-07-22` instead, and adding the Managed Agents header to them returns a 400. The `client.beta.files` namespace doesn't add `managed-agents-2026-04-01` at all. That matters when you filter `files.list` by `scope_id` to see one session's files, because that request requires the header and you have to pass it yourself through `betas`.